Getting `200` and the existing Bundle target back after attaching a Claude Tag Bundle a second time is expected behavior. It is one case of a wider rule: repeating a change doesn't move the resource away from where the first call left it, so a retry does no harm. That guarantee covers all changes in the beta Claude Tag API for Claude Enterprise organizations apart from Bundle creation, where a repeat produces a second Bundle.